**How do I debug a Skill?**

Test triggering and execution separately, says Anthropic's November 19, 2025 article on creating Skills. Triggering is whether Claude calls the skill at all; execution is how it carries out the instructions. When a skill fails to activate, broaden its description and add use cases. When it activates but the results are inconsistent, make the instructions more specific and include validation steps. The article also recommends building a test case library that covers normal usage, edge cases and out-of-scope requests.